Over 250 hours saved per week and a 5x gain in coaching efficiency are two customer-level results reported in an Anthropic case study of a Claude-based sales platform. The hours were a collective total for the go-to-market team at Engine, not a per-person figure. The coaching gain belonged to the AI healthcare company Abridge. Both companies obtained these results as customers of Attention, whose AI agents automate the administrative side of sales.